**I saw that NRI had a talk listed for Code w/ Claude 2026. Wasn't that the one about building customer chatbots? And who was presenting?**

No, the subject is model evaluation. NRI's Code w/ Claude 2026 session is titled "How NRI picks models with business-task benchmarks: A continuous eval loop for enterprise adoption." The speaker is Yuki Kitamura, General Manager. As the session is described, Kitamura shares NRI's evaluation-first approach and includes frameworks for evaluation-driven design in the agentic era. That approach rests on NRI's continuous, business-perspective evaluations of models across industries and business types, which go further than standard LLM benchmarks.